`${ZOOM_API_KEY}` and `${ZOOM_API_SECRET}` left as literal text in an environment file are the likely reason a health check reports that credentials exist while Zoom Scribe API calls still fail. The Scribe troubleshooting guide in the partner-built Zoom plugin (anthropics/knowledge-work-plugins) advises treating credentials as present only if they are real values, not unresolved shell placeholders. It also advises failing fast with a clear credential error before attempting Zoom calls.